**How engineering work shifted at Block**

Designing the migrations themselves, reviewing how agents behave and building more features for customers had become a larger share of design and engineering work at Block as models grew more intelligent. The shift started in 2025 with tools like Claude Code, though these then needed far more hands-on intervention. This account came in October 2026 from Bradley Axen, who leads AI capabilities at Block and who called the change in how Block builds things the largest effect AI had had on its work.